**How to fetch one full day from the Claude Code Analytics API with cURL**

These steps retrieve every record for one day from the Claude Code Analytics API, an Admin API endpoint on the Claude API. The examples authenticate with a Console Admin API key.

**1. Pick the day.** `starting_at` is the only parameter you must send. Give it a UTC date written as YYYY-MM-DD. The response covers that one day, and nothing after it.

**2. Choose a page size.** `limit` is an optional integer. Without it you receive 20 records per page, and the highest value allowed is 1000.

```bash
curl "https://api.anthropic.com/v1/organizations/usage_report/claude_code?\
starting_at=2025-09-08&\
limit=20" \
  -H "anthropic-version: 2026-10-21" \
  -H "x-api-key: $ANTHROPIC_ADMIN_KEY"
```

**3. Read the envelope.** The JSON body has three top-level fields. `data` is the array of records, `has_more` is a boolean that says whether more records remain, and `next_page` holds the cursor, an opaque string that marks your place in the results.

**4. Follow the cursor.** When `has_more` is `true`, copy `next_page` into the optional `page` string parameter and call the endpoint again:

```bash
curl "https://api.anthropic.com/v1/organizations/usage_report/claude_code?\
starting_at=2025-09-08&\
page=page_MjAyNS0wNS0xNFQwMDowMDowMFo=" \
  -H "anthropic-version: 2026-10-21" \
  -H "x-api-key: $ANTHROPIC_ADMIN_KEY"
```

The token above is only a sample. Use the one that your own previous response returned.

**5. Stop at the end.** Repeat step 4 until `has_more` comes back `false`. A response with no further pages ends like this:

```json
{
  "has_more": false,
  "next_page": null
}
```

The `data` array is omitted from that excerpt. Collect its records from every page, including the last one.